If an Anthropic PHP SDK client obtains its token through Workload Identity Federation or a CLI sign-in, the SDK writes the `Authorization` header itself. That is one example of the exceptions to the general rule for custom headers, under which your value replaces the matching header, even a default one. The option with this replacing behavior is `extraHeaders`, set through `RequestOptions::with()`. It is also the wrong place for an `anthropic-beta` header, since betas belong in a beta method's `betas` parameter.

```php
use Anthropic\RequestOptions;

$message = $client->messages->create(
    maxTokens: 1024,
    messages: [['role' => 'user', 'content' => 'Hello, Claude']],
    model: 'claude-opus-5-6',
    requestOptions: RequestOptions::with(extraHeaders: ['my-header' => 'value']),
);
```